Claude-issued auth (beta; Enterprise-managed auth on Team and Enterprise plans) is set up once per connector:

1. In Organization settings > Connectors, select the connector.
2. On the Configuration tab, click "Set up" next to Managed authorization.
3. On the Connect step, select "Claude-issued" under Identity source and copy the issuer URL.
4. Add the URL as a trusted issuer for your workspace in the service's admin console, or send it and the provider's setup guide to that service's admin.
5. Paste any workspace or tenant ID into Claude's tenant field.
6. Click "Test connection," then "Enable and continue."
7. Choose who gets the connector. All roles do by default.